Version 1.1.0 of the google-cloud-sdk package in Anthropic's TypeScript SDK, dated 2026-10-22, added API support for message threads. That was the single feature listed for the release. It was published one day after version 1.0.0 (2026-10-21), which had added support for API version 2026-10-21 as a breaking change.